Keeping admin work in a separate terminal window seemed like enough isolation to an engineer on a weather-alert app. He signed in there to manage the team's Claude Console organization and went on with ordinary development in his editor's terminal, assuming it was unaffected.

The environment variables he changed stay in the admin window, but the active profile does not. A profile is a named sign-in kept by the `ant` CLI, and this command makes `admin` the active one:

```bash
ant auth login --profile admin --admin
```

His other shells use that active profile too. Until he switches back, any client in them that relies on the active profile, such as the `ant` CLI, can run as an admin with the organization-wide `org:admin` scope. Running `ant profile list` before signing in shows the previous profile with an asterisk. If it was `default`, `ant profile activate default` restores it.